**New to the Anthropic Python SDK. What's the call to remove a group's install setting from a plugin, and which ID goes first?**

The target goes first, as a positional argument, and the plugin ID is passed as the `plugin_id` keyword. For the Claude Enterprise Plugins API:

```python
client = anthropic.Anthropic()

removed_setting = client.organization.plugins.installation_settings.remove(
    "rbac_group_01F3xQqQzXyWvUtSrQpOnMlK",
    plugin_id="plugin_01Hq3vX8kZcN2mB7pR4tY9wL",
)

print(f"plugin_id: {removed_setting.plugin_id}")
```

Here the target is a group's `rbac_group_` ID, so only that group's setting is removed. Pass `"organization"` instead to remove the organization-wide setting. This works on organization-owned plugins and needs an Enterprise Admin API key with the `write:plugins` scope.